While a budget simulation runs in the background, a grant-writing assistant receives a response with two things in it: a request to pause, and a document lookup through the MCP connector that has no result yet. The developer's code counts only the tools that it runs itself, sees none, and sleeps until the simulation ends.

That count is too narrow for async tools on the Claude Messages API. An application can hold a call to the `wait` tool, meaning leave it unanswered for a while, but not when the same response also calls another tool. A server tool call or an MCP connector call with no result counts as another tool call. One message answers every call of a response, so holding would delay that tool's first result.

The assistant should skip the hold, answer `wait` with an ordinary `tool_result` block, and send the next request.